A Claude Console (Claude Platform) developer who hopes to organize people into groups or inspect custom roles through the Admin API will find that neither is offered for that organization type. Those two resources, at `/v1/organizations/rbac_groups` and `/v1/organizations/rbac_roles`, belong to Claude Enterprise (claude.ai) alone, and the roles are limited to reading. Listing people and inviting them is different: both organization types use the same endpoints, `/v1/organizations/users` for members and `/v1/organizations/invites` for invites.